A late activity from the Compliance API's Activity Feed can arrive with a `created_at` that equals the `attested_at` of a stand-in you already hold for the control. In the daily Security posture check, you then swap the stand-in for the real activity. Until that happens, each run in which the endpoint shows the attestation is your cue to update the stand-in's `status` and `state`. These rules govern the row 10 placeholder, kept when the response has an attestation without a matching stored activity.